**Q: No Resume button anywhere on the agent's page. Self-hosted Managed Agents console. What's going on?**

A missing **Resume** can mean that risk detection, the feature that checks agent sessions and can pause agents, is off on your self-hosted Claude Managed Agents server. Go through the reasons it can be absent from the console:

- You use your own authorization service.
- The server is set up for several tenants, or to reject calls with no workspace.
- Your release doesn't include risk detection.
- `risk_detection.serve` is `false`.
- The database migration hasn't been applied, or the servers' database role lacks privileges on the new tables.
- A proxy doesn't pass `/cma-server/console/features` with the caller's `Authorization` header.

Separately, only an administrator can resume an agent that risk detection or an administrator paused.